`bash_code_execution_tool_result` is a content block in the Claude Messages API with a `tool_use_id`, an optional `cache_control` and a `content` object. The `content` is either a `bash_code_execution_tool_result_error` or a `bash_code_execution_result`. The latter has `stdout`, `stderr`, `return_code` and an inner `content` array of `bash_code_execution_output` items, each of which has a `file_id`.

```json
{
  "type": "bash_code_execution_tool_result",
  "tool_use_id": "TOOL_USE_ID",
  "content": {
    "type": "bash_code_execution_result",
    "stdout": "ok\n",
    "stderr": "",
    "return_code": 0,
    "content": [{"type": "bash_code_execution_output", "file_id": "FILE_ID"}]
  }
}
```